The `<budget:token_budget>` tag tells a model the total size of its context window. The Claude API places it in the system prompt of every request to Claude Sonnet 4.5 and Claude Haiku 4.5, the only models with context awareness (tracking of remaining context during a conversation):

```xml
<budget:token_budget>200000</budget:token_budget>
```

The value equals the context window available to the request, which is 200k tokens on both models. Injection is automatic, so developers have nothing to enable and never send the tag themselves. Claude Sonnet 4.5 is retired on Anthropic-operated platforms, while partner-operated platforms set their own retirement schedules.